**Questions and answers about GitHub Actions tokens and Claude API federation**

These answers cover Workload Identity Federation (WIF), through which a GitHub Actions run swaps its GitHub identity token for a short-lived Anthropic access token.

*Do I have to update anything when GitHub rotates its signing keys?*

No. GitHub makes its OIDC discovery document and JWKS (its key set) public, so the federation issuer you register with Anthropic uses discovery mode, and Anthropic refreshes the keys automatically after a rotation:

```json
{
  "name": "github-actions",
  "issuer_url": "https://token.actions.githubusercontent.com",
  "jwks": { "type": "discovery" }
}
```

*What information about my run is inside the token?*

Decoding it shows claims that describe the workflow run: `iss`, `sub`, `aud`, `repository`, `repository_owner`, `ref`, `sha`, `workflow`, `actor` and `event_name`. An example `aud` value is `https://api.anthropic.com`. A federation rule, which decides which runs can authenticate, is matched against these claims.

*Why does `sub` look different from one run to the next?*

It encodes both the repository and what triggered the run. A branch push yields `repo:<owner>/<repo>:ref:refs/heads/<branch>`, a pull-request run yields `repo:<owner>/<repo>:pull_request`, and an environment-gated deployment yields `repo:<owner>/<repo>:environment:<name>`.

*Can one rule cover several of those triggers?*

Yes, by loosening the rule's `subject_prefix` to `repo:your-org/your-repo:*` and adding a `claims.ref` constraint alongside it. Do this only when the rule really must accept multiple event types from one repository, a case that arises because the last segment of `sub` changes between `ref:...`, `environment:...` and `pull_request`. In every other case, keep the rule as specific as the workload allows.